**Q: I'm not a developer, and I only use Claude in the browser at claude.ai. A colleague gave me a folder with a SKILL.md file in it. I think I need to zip it up and upload it. Is that right?**

Yes. To install a custom Agent Skill in claude.ai, you upload it as a zip file. What your colleague handed you is the skill itself: an Agent Skill is an organized folder of instructions, scripts and resources built around SKILL.md, which Claude discovers and loads on demand for specialized work. The zip upload is the method for claude.ai. Claude Code works differently, with the folder placed in a skills directory such as `~/.claude/skills/`.